**Finding forgotten network routes before launch day**

An online coding school runs students' exercises in agent sandboxes that are meant to have no direct way out to the internet. Its Kubernetes cluster has IPv6 enabled and uses a DNS cache on every node. The school is upgrading self-hosted Claude Managed Agents from 0.16.0 to 0.20.0.

Both details can block the sandboxes. With `egress.mode` set to `closed` or `gateway`, after an upgrade from 0.16.0 or earlier, sandboxes don't start if they can do either of these things:

- reach the internet over IPv6
- reach node-level DNS, such as NodeLocal DNSCache

The operator should run the startup checks personally and close any open route that they reveal. Doing this early lets the school fix the routes before classes depend on the new release.